A grocery wholesaler has two buckets in one AWS account, one for each Claude-based vendor tool it uses. Its developer asks whether the roles created for the first bucket could reach into the second.

The bucket policy blocks that. On an Enterprise Frontier Safeguards (EFS) customer-held Amazon S3 bucket for Claude Platform, the statement `OnlyThisStacksAnthropicRoles` denies `s3:*` to IAM roles named `anthropic-efs-*`. The exception is roles in the bucket's own AWS account, with no path, whose names match `anthropic-efs-<role_digest>-*`. The role digest is 20 characters made from `organization_id`, `user_profile_id` and `bucket_name`, so it belongs to one bucket. A second statement, `NoAnthropicRoleUnderAPath`, denies every `anthropic-efs-*` role located under a path.

Any role of the wholesaler's own that needs the bucket, including the one running Terraform, must keep `anthropic-efs-` out of its name and path.